**Do I need to write my own "fetch next page" loop for list endpoints in the `anthropic` crate?**

No, the Anthropic Rust SDK (beta) can handle the paging. A list method on its own, such as `client.models().list(ModelListParams::new())`, returns a single page. Chain `auto_pager()` onto it and pull items one by one with `try_next()`. The SDK requests additional pages as they're needed:

```rust
let mut models = client.models().list(ModelListParams::new()).auto_pager();
while let Some(model) = models.try_next().await? {
    println!("{}", model.id);
}
```

The loop body sees individual models rather than pages, and the loop ends once every item has been read. Leaving out `auto_pager()` means working with one page only.